**More effort, 1.7× the tokens, no better score**

Paying 1.7× the tokens bought no measurable gain in one measured Claude model family: single-run screens put high effort under low effort, a gap inside the roughly ±6 noise band and so a tie. Raising effort cannot be counted on to raise the score. The term for this is weak monotonicity along the effort axis, and the staircase walk used to search model × effort for lower cost does not rely on that axis for quality.